# Review of a firewall change: telemetry rules for Claude Desktop on 3P

The proposed change covers devices running Claude Desktop on third-party (3P). All of them are on version 18.19841.0 or later, use Amazon Bedrock for inference, and have OpenTelemetry export configured. Both `disableEssentialTelemetry` and `disableNonessentialTelemetry` are `false`.

```text
BLOCK  sentry.io, *.sentry.io, *.ingest.us.sentry.io   (goal: stop crash reports)
ALLOW  claude.ai
ALLOW  browser-intake-datadoghq.com
```

**Comment 1: the block misses its goal.** From 18.19841.0 on, crash and error reports go to `claude.ai`, so they continue with Sentry blocked. Set `disableEssentialTelemetry` to `true` to stop them. Only earlier versions report to the Sentry hosts, which should remain allowed until every device has updated.

**Comment 2: the performance timing hosts are incomplete.** If `disableEssentialTelemetry` stays `false`, `claude.ai` handles crash and error reporting and performance timing, and timing needs six more hosts beside `browser-intake-datadoghq.com`:

```text
browser-intake-us3-datadoghq.com
browser-intake-us5-datadoghq.com
browser-intake-ap1-datadoghq.com
browser-intake-ap2-datadoghq.com
browser-intake-datadoghq.eu
browser-intake-ddog-gov.com
```

**Comment 3: `api.anthropic.com` is missing.** With `disableNonessentialTelemetry` at `false`, analytics events go to `claude.ai`, which is already allowed. Claude Code usage telemetry goes to `api.anthropic.com`, and that host also provides Anthropic's list of plugins that Claude Code checks for plugin updates. Its list of MCP servers, read when Claude Code starts, matters only on the Gateway and Claude API providers, so it doesn't apply to this Bedrock fleet.

**Comment 4: add the OpenTelemetry destination.** Configured OpenTelemetry export requires the host of `otlpEndpoint`. That URL can name a port other than 443 and can use plain `http://`, so match the rule to the configured value.